`run_queued_work()` is the coroutine that empties the environment's work queue in Anthropic's sample Python webhook handler for self-hosted Claude Managed Agents workers (beta). It is started when `session.status_run_started` fires, and it loops over the SDK poller with `async for`:

```python
async def run_queued_work() -> None:
    async for work in client.beta.environments.work.poller(
        environment_id=environment_id,
        environment_key=environment_key,
        block_ms=None,
        reclaim_older_than_ms=2000,
        drain=True,
        auto_stop=False,
    ):
        ...
```

Beyond the ID and key, the four settings are `block_ms=None`, `reclaim_older_than_ms=2000`, `drain=True`, and `auto_stop=False`.